**Our developers run Claude Code through an LLM gateway. Does CMEK cover its telemetry, and if not, how do we stop it?**

It isn't covered in that setup. When Claude Code connects through an LLM gateway or proxy, meaning a custom `ANTHROPIC_BASE_URL`, customer-managed encryption keys (CMEK) on Claude Platform do not apply to Claude Code's operational telemetry.

You can switch that telemetry off by setting the `DISABLE_TELEMETRY` environment variable to `1`. In a shell such as bash, that looks like this:

```bash
export DISABLE_TELEMETRY=1
```

Set the variable in the environment where Claude Code runs.